Wednesdays are wall-to-wall meetings for Grace, an engineering manager who still owns one service. It needs its date handling moved to a single shared helper, a job touching dozens of files. She has postponed it for a month because she never has two uninterrupted hours to sit beside a coding assistant.

Claude Code cloud sessions enable asynchronous development, meaning her attention and Claude's work don't have to happen at the same time. A cloud session runs on cloud infrastructure with code from her GitHub repository. Grace assigns the larger task before her first meeting, lets Claude work independently, and returns later to review the completed work. Her time is spent at the two ends: describing the refactor in the morning and reading the changes in the late afternoon.